**List and retrieve disagree on `updated_at`. Which one is right?**

*The same local session shows a later time when I fetch it by ID.*

Trust the direct fetch. In the Claude Enterprise Compliance API, `GET /v1/compliance/apps/sessions/local/{session_id}` and its `/messages` endpoint always reflect the exact latest retained call. On the list endpoint, `updated_at` is only a lower bound. It can briefly trail real activity when a session is still active at a page boundary or at the upper end of a `created_at` window.

This matters if you poll with overlapping `updated_at.gte` windows to catch new messages. You could stretch the overlap, but a periodic reconciliation pass over an older window is the more thorough option, because retrieval returns the exact state.